# The clocks in a Linked billing refresh: 2, 4, 10 and 30 seconds

Four short durations govern the recovery of a lost token refresh in Linked billing, part of the Claude Platform OAuth beta. One belongs to `auth.claude.com`, and three are choices in Anthropic's full refresh sample.

**30 seconds (server).** A refresh replaces the refresh token that was sent. For 30 seconds afterward, the first repeat of that token returns a new pair and revokes the pair that never reached the app. Two cases inside the window get `invalid_grant` while the connection stays: a token that was itself under 30 seconds old when replaced, and any repeat after the first.

The app uses this window when the refresh might have worked, meaning a `5xx` other than a `503` refusal, or a network drop after the request went out. It sends the token exactly one more time, right away. The replacement time is invisible to the app, so it counts from its first send and leaves a margin for arrival.

**2 seconds (sample).** This is the time allowed to reach the server.

**10 seconds (sample).** This is the time allowed for an answer.

**4 seconds (sample).** A second request may start only within this time of the first. It then has time to arrive inside the 30 seconds, and a request that used up the 10-second wait is already too late to be repeated.

```python
REQUEST_TIMEOUT = httpx2.Timeout(10, connect=2)
SECOND_REQUEST_DEADLINE_SECONDS = 4
```

If the second request returns tokens, store them and use only those. After any other result, no answer, or a missed deadline, retire that refresh token, stop refreshing the customer, and link them again.